**Troubleshooting: page numbers survive in text extracted from a lease PDF**

*Problem.* Your Python preprocessing for Claude legal summaries leaves stray numbers in the middle of sentences, wherever one PDF page ended and the next began.

*Likely cause.* The two cleanup steps were swapped. The page-number pattern looks for digits between newline characters, and collapsing whitespace turns every newline into a space. If the collapse runs first, the pattern has nothing left to match.

*Fix.* Follow the order in Anthropic's legal summarization example: join the pages with newlines, strip page numbers, and only then squeeze whitespace down to single spaces.

```python
import re
import pypdf

def get_llm_text(pdf_file):
    reader = pypdf.PdfReader(pdf_file)
    text = "\n".join([page.extract_text() for page in reader.pages])
    text = re.sub(r"\n\s*\d+\s*\n", "\n", text)
    text = re.sub(r"\s+", " ", text)
    return text
```

*Test document.* Try the corrected function on Anthropic's sample, a publicly available sublease agreement from sec.gov that the Claude Cookbook's summarization recipe also uses. It lives in the `anthropics/claude-cookbooks` GitHub repository and can be loaded into memory:

```python
from io import BytesIO
import requests

url = "https://raw.githubusercontent.com/anthropics/claude-cookbooks/main/capabilities/summarization/data/Sample Sublease Agreement.pdf"
url = url.replace(" ", "%20")
response = requests.get(url)
document_text = get_llm_text(BytesIO(response.content))
```

*Outside Python.* The PDF still becomes text before it is summarized, but the extractor changes. TypeScript uses `pdf-parse`, Java uses `org.apache.pdfbox:pdfbox`, C# uses `PdfPig` and Go uses `github.com/ledongthuc/pdf`. The Ruby counterpart is `pdf-reader`, the PHP one is `smalot/pdfparser` and the Rust one is `pdf-extract`.